`thinking` blocks travel with the conversation to whichever Claude model serves the next turn. The Claude API leaves out any block that the current model cannot read, so a harness has no reason to remove blocks before a switch. Each model in the route gets the same `messages`, with the thinking blocks intact. One exception exists: a model that doesn't accept mid-conversation `role: "system"` messages receives requests with those messages left out.